**Q: New admin here. I installed Claude Desktop to build our MDM configuration for third-party inference, and it wants me to log in. Should I make an account first?**

Don't sign in, and don't create an Anthropic account. Launch Claude Desktop on your admin workstation and remain on the login screen. On macOS, use the menu bar; on Windows and Linux, use the application menu ☰ in the top-left corner of the login screen. Choose **Help → Troubleshooting → Enable Developer Mode** first. After that, pick **Developer → Configure Third-Party Inference…**, which opens the in-app configuration window where you build the settings that you later export as an MDM profile.